Three curators at a museum can each freeze the agents that write audio-guide scripts, and nobody knows the full set that is on hold today. The IT lead must restore an older database and wants those same agents frozen afterward.

A self-hosted Claude Managed Agents restore undoes pauses made after the backup, so the record has to be taken from the server first. After stopping workers, applications and what starts sandboxes, an administrator reads every page of this list:

```
GET /v1/agents?include_archived=true
```

The lead notes each agent whose `status.type` is `pausing` or `paused`. On Kubernetes, the list is read again just before the servers are stopped.

When no server is running, the new release's servers are started first, servers only, so that the list can be read. If they can't start, the list is read after the restore, and it then lacks pauses that came after the backup.